Whether to accept a very large company's NDA on its own paper is a decision Claude is meant to escalate rather than take, when the business relationship matters. The reasoning is that Fortune 500 counterparties generally won't negotiate these agreements, so a RED flag (the most serious of the GREEN, YELLOW and RED triage results) needs calibrating: it may be a true deal-breaker, or it may just be "different from our form". This guidance appears under counterparty context in nda-review, a skill in the commercial-legal plugin of Anthropic's claude-for-legal repository.